**Q: A colleague told me that contributors to the Anthropic SDK for Python aren't supposed to write comments unless they really have to. Is that true?**

Yes. The SDK's CLAUDE.md contributor guide puts it as "Write no comment by default." If you are tempted to add a comment to explain a variable or function, the guide prefers that you give it a clearer name.

Comments are not banned outright. When one is needed, it should be a line or two long, and it should state a non-obvious why: the reason for the code that a reader would not work out by looking at it.